Teams that need to search for trademarks, review them and validate them across global trademark registers are the audience of one listing in the Claude marketplace on claude.com. That listing says its server helps such teams do this work faster. The server in question is Clarivate IPOne CompuMark Trademark MCP, offered as the plugin Clarivate IPOne CompuMark Trademarks.